Monitoring for a florist-delivery assistant is being trimmed. The proposal: drop the job that watches the company's bucket, since Anthropic already calls the server when something breaks.

Those calls are the customer-owned storage events `external_storage.failed` and `external_storage.recovered`, sent by organization webhooks on the Claude API (beta, header `webhooks-2026-10-07`). They must not be the only signal. Only Anthropic's once-a-day check starts them, so a problem can slip between two checks. If writes fail at noon and work again before the next check, the team might get neither event, and the bucket's `status.healthy` field stays as it was.

The team keeps two more signals. It watches for objects arriving in the bucket while it sends requests. It also catches up on missed events at a regular interval, such as once a day, by confirming the endpoint's `state` is `enabled` and listing its buckets.